**Hiding third-party plugin and skill names in telemetry**

*I never set `OTEL_LOG_TOOL_DETAILS` in my Claude Agent SDK deployment. Unset and `0` are the same thing, aren't they?*

They differ. Leaving the variable unset means you have not opted in to the extra tool detail that `OTEL_LOG_TOOL_DETAILS=1` adds to OpenTelemetry exports, such as tool input arguments. Setting `OTEL_LOG_TOOL_DETAILS=0` explicitly goes a step further: it also hides third-party plugin and skill names in the `plugin.name` and `skill.name` attributes. If you want those names kept out of the two attributes, set the variable to `0` in your process environment, or per call through `ClaudeAgentOptions.env` in Python or `options.env` in TypeScript.